The host rsi.cosens.ai is what a connector in one Claude marketplace plugin connects to. That connector is called Cosens, and it comes as part of the CoSens plugin, which is listed for recalling and saving durable context, uploading documents, and reusing Recipes learned from completed work.